The Anthropic SDK comes in eight languages for building on Claude Managed Agents (beta): Python, TypeScript, Java, Go, C#, Ruby, PHP and Rust. Python, Ruby and Rust share the package name `anthropic`. TypeScript uses `@anthropic-ai/sdk`, C# uses `Anthropic`, and Go uses a module path ending in `/v2`. Java projects declare `com.anthropic:anthropic-java:3.27.0` in Gradle or Maven. The PHP and Rust installs each include a companion package.

```bash
pip install anthropic                                         # Python
npm install @anthropic-ai/sdk                                 # TypeScript
go get github.com/anthropics/anthropic-sdk-go/v2              # Go
dotnet add package Anthropic                                  # C#
bundle add anthropic                                          # Ruby
composer require "anthropic-ai/sdk" "guzzlehttp/guzzle:^7"    # PHP
cargo add anthropic                                           # Rust
cargo add tokio --features macros,rt-multi-thread             # Rust
```